**SDK maintainer here. Any new obligations for us when a feature is removed from the MCP spec?**

None. SEP-2596 (created 2026-04-17), the Model Context Protocol's feature lifecycle and deprecation policy, says that removal imposes no additional requirements on SDK maintainers.

Your obligations come at the deprecation stage, which SDKs implement as part of the SDK Tiering System defined in SEP-1730. Once the revision that marks a feature Deprecated is released as Current, Tier 1 SDKs MUST flag the matching API surface in their next release with the language's native mechanism, such as `@Deprecated` in Java or `[Obsolete]` in .NET. They SHOULD also emit a runtime warning when the feature is used, for example Python's `DeprecationWarning`. These are conformance criteria for Tier 1 status.